A chemist suspects that an experiment from years ago bears on his current project, but the record is buried among old bench notes and finished studies. He wonders whether AI has helped scientists elsewhere link such material.

At Bristol Myers Squibb (BMS), it has. Anthropic's case study "Speeding up new medicine discovery" says BMS scientists used Claude to connect lab notebooks and past studies. The purpose was to find drug discovery opportunities and to pursue investigations faster, across a broader span of data. The case study adds that BMS teams were already exploring how Claude Science, which Anthropic had newly announced, could help the company move faster across early-stage discovery. The notebook work was described as in use, while the Claude Science work was described as exploration.